**Q: Reviewing an Anthropic PHP SDK PR with a second class tucked into one file, plus an `assert()` call. Report either?**

Not if they meet the conditions in REVIEW.md, the review instructions in anthropics/anthropic-sdk-php. It says not to report an `@internal` helper class declared in the file of its only user, unless the helper names a class from an optional package.

It also says not to report an `assert()` whose only job is to narrow a type for PHPStan, on a value the code already guarantees.

So check that the helper is marked `@internal`, is used only in that file and names no class from an optional package. For the `assert()`, check that it does nothing beyond narrowing the type and that the value is already guaranteed.